A copyright owner or agent sending a DMCA takedown has to vouch that the notice is accurate and that the sender may act for the rights holder. The required wording is "a statement that the information in the notification is accurate, and under penalty of perjury, that the complaining party is authorized to act on behalf of the owner of an exclusive right that is allegedly infringed." Anthropic's claude-for-legal repository, in the takedown skill of its ip-legal plugin, locates that language at §512(c)(3)(A)(vi) of title 17 of the US Code.